**`/reload-plugins` and plugin MCP servers**

`/reload-plugins` is the Claude Code command that loads plugin changes into a running session. When a user runs it and the reload applies, each MCP server declared by a plugin is handled according to what happened to its configuration:

- Unchanged configuration: the server keeps its connection.
- Changed configuration: the server reconnects.
- Server removed: it disconnects.

All three outcomes depend on the reload actually applying.